**Reply to a proposal: adding a log collector to the tunnel's Compose file**

Hi Marek,

You asked whether we can add a log collector service to the `docker-compose.yaml` for our MCP tunnel in Claude Enterprise, publish a port for it, and give the containers fixed names. Before we merge it, here is what it would cost us on this single host.

Today we apply changes with no gap. We start a second Compose project from the same directory, let the first project keep taking calls, check the second, and stop the first one last. Your proposal breaks the rules for that method in three places.

- **The collector.** The file may define `setup`, `mcp-proxy` and `tunnel-client`, and nothing else. A collector would be a fourth service.
- **The published port.** A `ports` entry disqualifies the file.
- **The fixed names.** So does `container_name`.

Trimming the proposal to just one of these wouldn't help, since each is enough by itself. The rest of the forbidden list is `name`, `networks` and any named volume, so storing the collected logs in a named volume in this file is out as well.

If any of these lands in the file, every later change has to be deployed with a gap, during which the host takes no new requests until open calls end and the new tunnel client connects.

Two other conditions apply however this decision goes: the tunnel must sit below its tunnel client limit, and our MCP servers must not use the first project's Docker network. We meet both now. I suggest that we leave this file with its current services and settings.

Dana